The host of a pub-quiz service generates questions with Claude and grades them on a fixed test set. Without touching anything, the developer ran it four times and got 61, 74, 66 and 78. Her first prompt edit then scored 76, and she is tempted to build on it.

Each of those identical runs is a rep, and these per-rep scores of the baseline (the unmodified app) swing widely. In that state a "win" is indistinguishable from variance, since 76 sits inside the range that the unchanged app already produces.

The `/claude-api hillclimb` workflow, which improves an app through rounds of edits against a fixed eval, gives two ways forward instead of chasing noise. She can raise the rep count, or she can pick a calmer slice of the eval, a subset of cases whose scores hold steady at small rep counts.